**A 16-character password that appears only once**

After a user clicks "Generate" at myaccount.google.com/apppasswords, Google displays 16 characters that must be copied on the spot, since there is no second viewing. The choices leading up to that click are "Mail" in the dropdown and then a device, or "Other" with the name "Email Agent". The account needs 2-Factor Authentication beforehand. The result is the Gmail App Password that Anthropic's Email Agent Demo, a Claude Code SDK sample for local development, needs to connect to Gmail over IMAP.